**Q: Format of the `execution_file` log from the Claude Code Base Action? Where's Claude's answer in it?**

The file is a JSON array of top-level events written by the SDK, and each event has a `type` field. Two types matter when you want Claude's text.

An event with `type` `'result'` holds the final answer as a string in its `result` field. An event with `type` `'assistant'` keeps its text deeper, inside the `message.content` array, in blocks whose own `type` is `'text'`. The action's README pulls text from an assistant event like this:

```js
review = entry.message.content
  .filter((block) => block?.type === 'text' && typeof block.text === 'string')
  .map((block) => block.text)
  .join('\n');
```

Here `entry` is one event from the parsed array.